Dev runs the service that gives a verdict on content his logistics company adds to Claude projects, through Inference hooks. After a shaky afternoon he wants a list of documents that were saved without an answer from his service, along with the reason.

The Compliance API activity feed (`GET /v1/compliance/activities`) reports this in the field `inference_hooks_not_checked_reason`. It appears on two project document activities: `claude_project_document_uploaded` and `claude_project_document_updated`. It explains why the document, or the new content in the case of an update, was stored with no verdict from the Inference hooks endpoint. The value is `"circuit_breaker_tripped"`, `"failed_open"`, `"unspecified"` or null.

In Python, given one activity from the response's `data` array:

```python
reason = activity.get("inference_hooks_not_checked_reason")
if reason:
    print(activity["claude_project_document_id"], reason)
```

Records without the field need care, because its absence does not prove that a check ran.